**Auto mode configuration ignored in a repository's local settings file**

If auto mode configuration kept in a project's `.claude/settings.local.json` has no effect in Claude Code, the cause may be a change from July 11, 2026. Starting with version 2.1.207, that repo-resident file was no longer a place auto mode looked for its setting. The fix is to move the `autoMode` entry into `~/.claude/settings.json`.